To save storage, a language school's lesson planner stops keeping chat history once it adopts message threads. It generates worksheets through async tool calls, which deliver a late result after the call's first result. Then a worksheet delivery fails, and nothing is left to rebuild from.

The app needs its own copy of each conversation. On the Claude Messages API, a continue request (any request after the thread's create request) that sends a result can return a 404 error with the code `thread_not_found`. This can happen even on a thread that was just used. Some threads don't accept late results at all, and only this error reveals it.

Every late result send should therefore include a handler for the error. The handler replays the stored conversation in a new create request that includes the worksheet result. The new thread can expire too, so the stored copy must stay current.